# Decision Guide: Classifying a Zoom RTMS Status Code

RTMS_STATUS_CODE is the Zoom RTMS enum of result codes. These questions sort a code by the kind of problem it names, using the meanings listed in the RTMS skill of the partner-built Zoom plugin for Claude.

**Is it 0?** STATUS_OK means success.

**Is it 1 to 7?** A basic element was invalid: the message type (1), the RTMS stream ID (2), the signature (3, STATUS_INVALID_SIGNATURE), the payload (4), the event list (5), the event type (6) or the media type (7).

**Is it 8, 15 or 16?** A connection is duplicated or already exists. STATUS_DUPLICATE_SIGNAL_REQUEST (8) concerns a duplicate signaling connection, and STATUS_DUPLICATE_MEDIA_DATA_CONNECTION (16) concerns a duplicate media data connection. STATUS_MEDIA_DATA_ALL_CONNECTION_EXIST (15) says that all media data connections already exist.

**Is it 9 to 13?** A stream type is not supported. In order, the codes cover audio (STATUS_MEDIA_TYPE_AUDIO_NOT_SUPPORT), video, screen share (called deskshare in the code's name), transcript and chat.

**Is it 14?** STATUS_MEDIA_TYPE_INVALID_VALUE reports an invalid media type value. It is a separate code from 7, STATUS_INVALID_MEDIA_TYPE.

**Is it 40 to 43?** These are the last four codes:

- 40 STATUS_INVALID_RTMS_SESSION_ID points to the session ID, whereas code 2 points to the stream ID.
- 41 STATUS_INVALID_CLIENT_READY_ACK reports an invalid client ready ack.
- 42 STATUS_INVALID_EVENT_SUBSCRIBE reports an invalid event subscription payload.
- 43 STATUS_INVALID_MEDIA_TRANSCRIPT_SROUCE_LANGUAGE reports an invalid transcript source language. The plugin's reference spells the name with "SROUCE".

Codes 17 to 39 concern invalid media parameters.